Letting a smaller Claude model ask a frontier model for plans and corrections takes a different step depending on where the agent runs. A Claude Managed Agents session gets this ability when you give it an advisor, and Claude Code supports escalating hard decisions as well. For a direct request to the Claude API, include the advisor tool, which is in beta.